With in-app Workforce Identity sign-in, the **Google Cloud sign-in** row of Claude Code's `/status` output shows `signed in` and the host of the organization's identity provider. In this sign-in, configured in the Enterprise Admin Console, the developer signs in at the identity provider and Google Cloud exchanges the provider's ID token for a Google Cloud token. The row adds the developer's sign-in name if that ID token has an `email`, `preferred_username`, `upn`, or `unique_name` claim.